A developer is prototyping a chess coaching app and expects to find Claude's reasoning in the Claude API response. No matter how hard the board position is, the response holds only answer text. The request specifies a model and messages, and says nothing about reasoning.

One cause to check is the model's default. On some Claude models, thinking is off until the request sets the `thinking` parameter, so a request that leaves it out gets no thinking block. Defaults differ by model: Claude 5 and later models think by default.

If the coaching app uses a model whose default is off, the developer needs to set `thinking` in the request, using a thinking type that fits that model. Occasional missing blocks after that can be normal, since adaptive thinking lets Claude skip reasoning on requests it can answer directly.